Someone reading the text or JSON output of `/code-review` from a `claude -p` run can tell why a minor issue or an older bug was reported despite the default filter. That filter hides nits and pre-existing bugs below `max` effort on Fable models and Claude Opus 5.5 or later, in `-p` runs from Claude Code v2.1.347. Two reasons keep such a finding visible: Claude marks it as a security problem, or as a `REVIEW.md` violation. The reply text records the reason as a `category` of `security` or `review-md`, respectively.